**Q: If my approval prompt crashes, or nobody's at the keyboard, I figured the safe move is to let the call through so the agent isn't stuck. Bad idea? Claude Managed Agents, async tools, Python.**

Do the opposite. Anthropic's example client fails closed in three places. An exception in `approve(call)`, the function you write to ask a person or apply a rule, becomes a denial:

```python
try:
    result = "allow" if approve(call) else "deny"
except Exception:
    result = "deny"
```

Second, `approve` itself should deny when no one is attending. Third, a custom tool call whose `evaluated_permission` isn't `allow`, `ask` or `deny` stops the client and never runs:

```python
raise RuntimeError(f"Not running {event.id}: its permission is {event.evaluated_permission}")
```

The denial is still sent as a `user.tool_confirmation`. With async tools, a pending approval holds only its own call, not the agent.